**When is an output style actually the right tool in Claude Code? I was going to put all my rules in one so they're enforced.**

An output style won't enforce anything. In Claude Code it is a set of instructions that Claude follows, with no mechanism guaranteeing the result. It fits when you want every response to have a certain voice, length, or format, or when Claude should take on a different role, such as a writing assistant or a data analyst. It suits those needs because it covers the entire session and one command switches it, for example `/output-style concise` (the command requires Claude Code v2.1.269 or later).

Two kinds of rules belong elsewhere. If a rule is narrower than every response, such as instructions for one kind of task, a skill fits better. If it has to happen without fail, use a hook, which Claude Code runs itself.